**Q: Steps for a Zoom Team Chat slash command, start to finish?**

The team-chat skill in the Zoom plugin, a partner-built Claude plugin in Anthropic's knowledge-work-plugins repository, lays out a four-step pattern for slash commands built on Zoom's Chatbot API:

1. Configure the command, written as `/yourcommand` in the example, in the Chatbot feature settings.
2. A user runs that command in Team Chat.
3. Your app's webhook receives a `bot_notification` event (or equivalent) that carries the command text.
4. Your app parses the arguments and responds with a message card.

Step one is setup, step two is the user's action, and the last two are handled by your app.